**`tool_use` and `tool_result` blocks in MCP sampling**

A `tool_use` block in Model Context Protocol (MCP) sampling represents the model's call to a tool and has `id`, `name` and `input`. A `tool_result` block answers it, repeating the id in `toolUseId` and returning output in a `content` array. Sampling is how servers request LLM completions through clients, and it is deprecated as of protocol version `2026-07-28`.

```json
{
  "type": "tool_use",
  "id": "call_abc123",
  "name": "get_weather",
  "input": { "city": "Paris" }
}
```

```json
{
  "type": "tool_result",
  "toolUseId": "call_abc123",
  "content": [
    { "type": "text", "text": "Weather in Paris: 18°C, partly cloudy" }
  ]
}
```